**Can one of the workers in a Claude Code agent team be a non-Claude tool? I'd like to slot our internal analyzer in as a teammate.**

Not as a worker. Whichever parallel approach you pick in Claude Code, the workers are always Claude sessions. That holds for subagents, agent view, dynamic workflows, and projects, just as it does for agent teams, which are experimental and disabled by default. Your analyzer can still take part in the work, but by a different route: expose it to Claude as an MCP server. The analyzer then becomes something available to Claude, while the teammates doing the coordinating and the tasks remain Claude sessions.